**The `claude-gateway` target group and its `/readyz` health check**

The `claude-gateway` target group connects the internal Application Load Balancer (ALB) to Claude apps gateway, the private endpoint for Claude Code sessions, in the worked AWS example on ECS Fargate. It uses protocol HTTP, port 8080 and target type `ip`, and it health-checks the gateway at the path `/readyz`. `$VPC_ID` is the ID of the VPC that the gateway runs in:

```bash
TG_ARN="$(aws elbv2 create-target-group --name claude-gateway \
  --protocol HTTP --port 8080 --vpc-id "$VPC_ID" --target-type ip \
  --health-check-path /readyz \
  --query 'TargetGroups[0].TargetGroupArn' --output text)"
```